**Clearing stale tool results from a long conversation**

Long agent conversations on the Claude API accumulate tool results and thinking blocks that the model has finished using, and those tokens are resent on later calls. Clearing them shrinks the input, but a developer who also uses prompt caching pays a price each time: the cache restarts where the clear happened, and the following call processes everything past that point without the cache. Earlier thinking stays valid after a clear on the 5.5 models, Opus 5.5 among them. The feature that does this clearing is context editing.